**Claude Tag in Slack: what a member without it sees**

The **Claude Tag in Slack** capability decides whether Claude Tag acts on a member's @-mentions and DMs once an Enterprise organization has turned on **Restrict to roles with Claude Tag access**. If none of the member's roles grants the capability, Claude doesn't act on the request. The member instead receives a notice that only they can see, saying their role doesn't allow Claude Tag and that they should ask their admin for access.